If the names, email addresses, and roles of organization members show up in Terraform state, check whether the configuration reads members through a data source. The beta Anthropic Terraform provider has two that put this information in state: `anthropic_organization_user` and `anthropic_organization_users`. Because Terraform writes its state as plain text, those member details are readable by whoever can open it.